On a Windows laptop, an accountant named Leila is writing a script that has Claude categorize expense descriptions. She signed in from a Linux terminal on that laptop, then launched the script from an ordinary Windows terminal, and it didn't find her sign-in.

The Linux terminal is Windows Subsystem for Linux (WSL). On Windows, the `ant` CLI, which signs a developer in to the Claude API, can be installed inside WSL with the curl command:

```bash
curl -fsSL https://platform.claude.com/install/ant.sh | sh
```

One condition comes with that setup. After signing in with `ant auth login` inside WSL, the code also has to run inside WSL so that it finds the sign-in. Leila's fix is to start the script from her WSL terminal, the same environment in which she signed in.